An item outside a slide's scope, or a feature that is absent, takes the × symbol, while an in-scope item or a feature that is present takes ✓. Commentary and general enumeration use •. Rankings and process steps are numbered 1. 2. 3., and secondary points beneath a main bullet begin with –. These five pairings of context and symbol come from the Bullet Symbols table of the pitch-deck skill, which Anthropic publishes in the Pitch Agent plugin of its financial-services GitHub repository.